Kenji maintains an operations agent that lists a company's servers, checks each one, then investigates those that fail. His logs show a long chain of turns: one result returns to the model, the model asks for the next call, and so on down the list.

Chains of this kind are sequential dependencies, meaning each step needs the output of an earlier one, and Programmatic Tool Calling (PTC) in the Claude API optimizes them. Claude writes code that orchestrates the whole workflow in the code execution environment. The code makes tool calls in a loop and maintains state across calls, so what it learned about the first server is still available when it reaches the last. Many sequential API round trips become fewer calls with smarter orchestration. Kenji should confirm his check tools are safe for repeated execution without human oversight.